**Troubleshooting: token limits on Claude Opus 4.7**

*Symptom: a document set that fit in 1M tokens on an older Claude model no longer fits on Claude Opus 4.7.*

The context window of Opus 4.7 is 1M tokens, but the number of words in a token depends on the tokenizer, the component that splits text into tokens. The current tokenizer arrived with Opus 4.7. On it, 1M tokens holds roughly 555k words, or about 2.5M Unicode characters. Models released before Opus 4.7 fit about 750k words in the same 1M tokens. A 650k-word corpus falls between those figures, so it could fit an earlier model's 1M tokens and exceed the window on Opus 4.7. Redo word-based estimates with the 555k figure.

*Symptom: you need a response longer than 128K tokens.*

On the synchronous Messages API, Opus 4.7 produces at most 128K output tokens. A higher ceiling is available in beta on the Message Batches API: with the beta header `output-300k-2026-03-24`, output can reach 300k tokens. The header works for Claude Opus 5.5, Opus 5, Opus 4.8, Opus 4.7, Opus 4.6, Sonnet 5.5, Sonnet 5, Sonnet 4.6 and Haiku 5.5. Moving the work to batches also halves the token price, because Batch API requests are 50% off the $5 input and $25 output rates per million tokens on Opus 4.7.

*Symptom: you expected an image back.*

Opus 4.7 accepts both text and images as input, and its output is text.